AfterShip Channels for TikTok Shop is a plugin listed in the Claude marketplace. Its tagline is "List, sync & grow your TikTok Shop business". According to the listing, the plugin brings a seller's multi-channel commerce and affiliate operations into Claude, so it covers both selling across several channels and promotion through creators.